**Why gateway and identity logs do not join on the session**

An engineer correlating Claude for M365 telemetry with other systems might try to match the session identifier on OpenTelemetry spans against logs from the organization's gateway, model provider, bootstrap endpoint, or identity provider. That join returns nothing, since the add-in for Excel, PowerPoint, Word, and Outlook never sends the identifier to any of them. The attribute in question is `session.id`, which is useful for filtering spans at the custom collector but not as a key into those external logs.